# How to switch an orchestration mode on and off with mid-conversation system messages

This procedure uses the Anthropic Python SDK and follows the `ModeAgent` class from Anthropic's orchestration-mode example. The mode tells the model to fan substantive work out to subagents by default. It is toggled with mid-conversation system messages, which are `{"role": "system", "content": ...}` entries inside the `messages` array. Confirm that your model and platform support them; the example uses `claude-opus-5-6`.

**1. Write three texts.** `MODE_ENTER` is the full mode text, sent on entry. `MODE_REFRESH` is a one-line refresher, sent every `TURNS_BETWEEN_REFRESHERS` user turns. `MODE_EXIT` is the notice that the mode has been turned off. Reset the refresher counter whenever you send the full text or a refresher.

**2. Record the toggle without sending anything.** `set_mode()` only updates state, and the notice travels with the next user turn. Queue an exit notice only if the mode was already announced, and cancel it if the mode is turned back on before that turn.

**3. Append the user message, then the system messages that are due.** `_due_system_messages()` returns whichever of the three texts are owed:

```python
self.messages.append({"role": "user", "content": user_input})
self.messages.extend(self._due_system_messages())
self._turns_since_reminder += 1
```

This order meets the placement rule that a mid-conversation system message follows a user turn, and it leaves every cached byte ahead of the new message untouched.

**4. Send the same request shape in either state.**

```python
with client.messages.stream(
    model=self.model,
    max_tokens=64000,
    system=SYSTEM_PROMPT,
    output_config={"effort": EFFORT},
    tools=[WORKFLOW_TOOL, BASH_TOOL],
    messages=self.messages,
    timeout=REQUEST_TIMEOUT_SECONDS,
) as stream:
    response = stream.get_final_message()
```

`SYSTEM_PROMPT` stays static for the whole session, with the mode on or off. `WORKFLOW_TOOL` is the fan-out tool's definition and `BASH_TOOL` is the shell tool's. `EFFORT` is `"xhigh"`, and setting effort at the top level of a request needs no beta header.